A university on Claude Enterprise wants per-person usage for autumn 2025, plus a view of what happened this morning. Its developer finds an older script that calls `user_usage_report` and hopes an older endpoint will reach further back or update sooner.

It does neither. Four Claude Enterprise reports under `/v1/organizations/analytics/` are legacy: `usage_report`, `cost_report`, `user_usage_report` and `user_cost_report`. They have the same time limits as the newer beta Usage and Cost Analytics endpoints (`/v1/organizations/analytics/usage` and `/cost`):

- The earliest date is 2026-01-01.
- The lookback is 456 days.
- Data arrives with a delay of 4 to 24 hours.

Autumn 2025 falls before the earliest date, and this morning's activity may not have landed yet. These four reports are different from the legacy Admin API reports `usage_report/messages` and `/v1/organizations/cost_report`, which have no date floor.